# Questions and answers: when Claude Code worktrees need plain git

Claude Code creates and cleans up most worktrees (separate working directories, each on its own branch) without help. A few jobs still call for a git command.

**Can I make worktrees start from an existing branch such as `staging` through settings?**

No. The `worktree.baseRef` setting doesn't take a branch name. Create the worktree with git directly when it must start from a specific existing branch.

**I only want my unpushed commits in the new worktree. Do I need git for that?**

A setting is enough. This makes new worktrees branch from your local `HEAD`:

```json
{
  "worktree": {
    "baseRef": "head"
  }
}
```

**The periodic sweep, which removes old subagent and background-session worktrees, kept one. How do I delete it?**

Run `git worktree remove` on it. Uncommitted changes or untracked files require `--force`:

```bash
git worktree remove --force .claude/worktrees/feature-auth
```

If git answers that the worktree is locked, run `git worktree unlock` on it and then repeat the removal. Push or merge its commits before you reuse the name with `--worktree`, because Claude Code then overwrites the `worktree-<name>` branch without checking for unmerged commits.

**Why did `claude --worktree "#1234"` exit with `Error creating worktree: Failed to fetch PR/MR #1234`?**

One cause is a prompt that couldn't be shown. The pull request fetch doesn't pause for terminal input, so it fails when git or ssh wants a password, a key passphrase, or approval of a new SSH host. Load the key in `ssh-agent`, run `git fetch` yourself once to record the host, and start Claude Code again.